**Our cost tool multiplies input price by 10% for every Claude cache hit. Is that accurate across models?**

It's right for some models and too high for others. The price of a prompt caching read is a share of the model's base input price, and that share comes in three levels:

- **2.5%** on Claude Fable 5.2, Claude Mythos 5.2, Claude Fable 5.1 and Claude Mythos 5.1
- **5%** on Claude Opus 5.6, Claude Opus 5.5, Claude Sonnet 5.6 and Claude Sonnet 5.5
- **10%** on other models, Claude Fable 5 among them

For example, Claude Fable 5's $10 input rate gives $1 per million tokens read from cache, while 2.5% of Claude Fable 5.2's $8 rate is $0.20. Store the percentage per model in your tool.